**Q: 400 on `client.beta.memory_stores.create`. Our HTTP wrapper adds the Managed Agents beta header to every request. Related?**

Yes, if the wrapper adds `managed-agents-2026-04-01`. Memory stores in Claude Managed Agents (workspace-scoped collections of text documents that persist across sessions) are in public beta under a header of their own, `agent-memory-2026-07-22`. The SDK sets that header automatically on all `client.beta.memory_stores.*` calls. When your wrapper adds `managed-agents-2026-04-01` on top, the memory store request carries both headers, and sending both returns a 400.

Exclude memory store calls from the wrapper's header injection and let the SDK handle them. Session calls are different: attaching a store to a session still uses `managed-agents-2026-04-01`.